**Right status, valid body, on time: three ways a test reply can miss**

A reply whose body isn't a valid allow or deny verdict shows up as "Unparseable response" when you run **Test connection** for Claude Enterprise Inference hooks. An AI security server that redirects, or sends any status besides HTTP 200, earns "Non-200 status", since redirects are never followed. One that runs past the timeout without a verdict earns "Timeout". A separate problem lies with the organization: lacking a signing secret produces "Signing secret required", resolved by **Generate secret** under **Request signing** followed by another test.